**Retrospective: what our EFS rollout for the translation service taught us**

Our translation service runs on Claude Platform. We answer No to the Enterprise Frontier Safeguards (EFS) question about end users and we hold the key and bucket, so a single approved user profile covers the whole application.

*What went to plan.* Organization setup came first, before any work on the profile, and we did its workspace step in the Claude Console as that path calls for.

*Where we lost time.* The Console asked about our end users, we answered **No** with EFS selected, and setup produced a new user profile. An engineer copied its ID from the Console's **User profiles** page, which is the right place to find that ID, and began wiring it in. A colleague then pointed out that we already had a profile approved for the whole application. Only one approved profile is needed, and an existing approval is the one to keep even when setup creates another profile, so we reverted to the earlier ID.

*What we added late.* Our first logging draft stored only message IDs. Since all customers share the profile, it can't show which customer a request came from. Each log line now pairs the message ID with the customer ID from our own system.

*How we verified.* With the approved profile in place and production traffic still held back, we sent test requests and looked in our bucket for new objects. They appeared, and we opened the service to real traffic afterward.